A paralegal at a small property firm wants margin notes added to a lease draft in Word. She assumes that Claude only has to insert one line of text into the file. Comments in a `.docx` take more than that. A `.docx` is a ZIP archive of XML files, and according to the docx skill in Anthropic's anthropics/skills GitHub repository, comments require six cross-linked files.

A skill is a folder of instructions, scripts and resources that Claude loads for a specialized task. Because six files have to refer to one another, the docx skill tells Claude to use the helper script that comes with it, `scripts/comment.py`. The path is relative to the skill's directory. Run against an unpacked copy of the lease, the call looks like this:

```bash
python scripts/comment.py unpacked/ "Fees & expenses cap is too low"
```